A test engineer wants a fake reply for a unit test of code that retires tunnel certificates. Guessing at field names has already produced one mock that matched nothing real.

The code calls Archive Tunnel Certificate in the Claude API's Tunnels API (`POST /v1/tunnels/{tunnel_id}/certificates/{certificate_id}/archive`). A successful 200 response is a JSON object shaped like this, with placeholder values:

```json
{
  "id": "id",
  "archived_at": "2019-12-27T18:11:19.117Z",
  "created_at": "2019-12-27T18:11:19.117Z",
  "expires_at": "2019-12-27T18:11:19.117Z",
  "fingerprint": "fingerprint",
  "tunnel_id": "tunnel_id",
  "type": "tunnel_certificate"
}
```

There are seven fields: `id`, `archived_at`, `created_at`, `expires_at`, `fingerprint`, `tunnel_id` and `type`. The three `_at` fields are timestamps, and `type` is `"tunnel_certificate"`. Real requests require the `anthropic-beta: mcp-tunnels-2026-06-22` header. Because the Tunnels API is in research preview and may change without a deprecation period, the mock may need updating later.